Meeting notes at a screenwriting-software company say "benchmark Fable and Mythos, all versions." The developer assigned to it has to turn that line into a test matrix and estimate which runs can start right away on Claude Models on Google Cloud (Google managed).

Each family has three versions, 5.2, 5.1 and 5, so the matrix has six rows. The Agent Platform API model IDs for Claude Fable are `claude-fable-5-2`, `claude-fable-5-1` and `claude-fable-5`. For Claude Mythos they are `claude-mythos-5-2`, `claude-mythos-5-1` and `claude-mythos-5`.

The Mythos half needs a caveat in the plan: Claude Mythos 5.2, 5.1 and 5 all have limited availability, described at https://support.claude.com/articles/14604842. The Fable versions carry no such label. Because regional endpoints serve only Claude Sonnet 4.6 and earlier models, the benchmark should use a global or multi-region endpoint.